**Q: We prototyped on a preview shape of Claude Managed Agents and are coming back to it now. Is a move to GA supported, and are skills and memory available?**

Yes to both. Migration paths exist from earlier APIs and from preview shapes to GA (generally available) managed agents, which covers a prototype like yours. Skills are supported, with a model for how they are packaged and how they are loaded. Memory is supported as a resource, and it has its own scoping and lifecycle. While you plan the move, treat these as separate items: follow the migration path for the existing code, learn the packaging and loading model for skills, and decide how memory's scope and lifecycle fit your application.